`"type": "search_result"` marks a Claude Messages API content block whose `content` array can list several separately citable passages. This JSON divides an API guide into three:

```json
{
  "type": "search_result",
  "source": "https://docs.company.com/api-guide",
  "title": "API Documentation",
  "content": [
    {"type": "text", "text": "Authentication: All API requests require an API key."},
    {"type": "text", "text": "Rate Limits: The API allows 1000 requests per hour per key."},
    {"type": "text", "text": "Error Handling: The API returns standard HTTP status codes."}
  ],
  "citations": {"enabled": true}
}
```

The `source`, `title` and `content` fields are required. The `citations` object is optional, and citations stay disabled without it. All search results in a request need the same citation setting, or the request returns an error.